**Predict the outcome: four session-creation cases**

Each case involves a Claude Managed Agents (beta) multiagent session. The lead is the agent that the session runs, and an override is an agent configuration change passed when the session is created.

*Case 1. The lead and all its listed agents pin the same `inference_geo`. An override changes the lead's pin.*

The request is rejected with a 400 validation error. The pin lives in the `model` of each agent definition, and the lead plus every agent under `subagents.predefined_agents` and `workflows.predefined_agents` must share one value or have no pin at all. Passing the check at save time isn't final, because it runs again when an override alters a pin.

*Case 2. The lead lists `{"type": "self"}`, and an override supplies different MCP servers.*

The replacement applies to the lead and to its `self` copies. Agents referenced by ID are unaffected by overrides.

*Case 3. Two subagents each declare a different MCP server, and the session is created this way in Python:*

```python
session = client.beta.sessions.create(
    agent=lead_agent.id,
    environment_id=environment.id,
    vault_ids=[vault.id],
)
```

Both subagents' threads receive the vault's credentials, since `vault_ids` is session-scoped and applies to every thread. Authenticating both servers requires a credential for each one, whether or not the lead declares them.

*Case 4. The agent declares `https://api.githubcopilot.com/mcp/`, and the credential's `mcp_server_url` is `https://API.githubcopilot.com/mcp`.*

The URLs match. Before comparison, the scheme and host are lowercased, and default ports and trailing slashes are removed. A different path, subdomain or non-default port would prevent the match, which makes these two URLs worth comparing when a declared server's calls fail to authenticate.